Organising a city half-marathon takes months, and the race director's planning agent falls short in three ways. It loses track of the route negotiations between sessions, it repeats a water-station layout that runners criticised last year, and it retains nothing about local suppliers.

Each gap matches a use case of Claude's memory tool. The tool fits an agent that has to keep project context across multiple sessions, as with the route. It fits one that should carry lessons from past interactions, decisions and feedback into new tasks, as with the water stations. And it fits one that accumulates a knowledge base over time, as with the suppliers.

On a Claude 4 or later model, the developer adds `{"type": "memory_20250818", "name": "memory"}` to `tools` and writes a client-side handler that executes Claude's file requests under `/memories`, using storage the developer controls.